An analyst at a small software company pastes quarterly numbers into a tool built on the Claude API and gets back a flat recap. He wants something with structure that he can act on.

Giving Claude a role in the system prompt addresses this. A system prompt is supplied separately from the question; in the Messages API it goes in the `system` parameter. The Claude documentation used in the Claude Cookbook guide "Retrieval augmented generation" (July 2, 2024) compared a financial analysis produced with a role-based system prompt against one produced with no specific role. The version with a role was more detailed, more structured and more actionable.

The analyst can ask the tool's developer to state a fitting finance role in `system` and send the figures as before. The comparison reflects the documentation and models of July 2024, when Claude 3 Haiku and Claude 3.5 Sonnet were in use.